Priya wrote a Claude Code add-on that runs a heavy calculation in plain JavaScript. It finishes on her machine, but on a teammate's older install the step never seems to happen. The calculation takes about 25 seconds.

Her add-on is a mod, a plugin whose hooks are functions that react to events. A hook's own execution time for one event is limited to 40 seconds on Claude Code v2.1.339 or later and 10 seconds on earlier versions. Claude Code skips a hook that exceeds a time limit, which explains what her teammate sees.

Only the hook's own time counts. Time inside `next` or in a mods API call is excluded, except for `$.clock.sleep`, which counts. A `prompt.edit` hook gets just 50 milliseconds. Priya can have the teammate update to v2.1.339 or cut the calculation below 10 seconds.